Daniel's furniture company is starting to sell in a second country, and he wants order updates to go out by text there too. He doesn't know what kind of sending number that country allows or what details he must supply.

The Sent connector for Claude answers this through its compliance features. It checks SMS sender requirements by country and by number type, and the types it covers are 10DLC, toll-free, short code, local, mobile and alphanumeric sender ID. It can also produce a setup plan that lists the required fields. The two tools are `compliance.requirements` and `compliance.setup_plan`. Daniel can name the country and a number type, ask Claude for the requirements, and then ask for the plan with the fields to fill in.